When you need every bucket that your organization has registered for Enterprise Frontier Safeguards (EFS) customer-owned storage, a Claude Platform beta, expect a paged list that starts with the newest. A page holds 20 results unless you set `?limit=`, which allows up to 1,000. The response's `next_page` value goes into `?page=` on the following request. The Admin API call behind this list is `GET /v1/organizations/external_storage`.